**How to change the permission mode mid-session in each Claude Code interface**

Claude Code lets you change a running session's permission mode, which governs what Claude may do without a prompt. The control sits in a different place in each interface.

**VS Code extension.** Click the mode indicator at the bottom of the prompt box. The labels correspond to these config values:

| Label | Value |
| :- | :- |
| Manual | `default` |
| Accept edits | `acceptEdits` |
| Plan | `plan` |
| Auto | `auto` |
| Bypass permissions | `bypassPermissions` |

Auto is listed only when auto mode is available.

**JetBrains plugin.** Because the plugin runs Claude Code inside the IDE terminal, the CLI controls apply. Press `Shift+Tab` to cycle through modes, or choose one at launch:

```bash
claude --permission-mode plan
```

**Claude desktop app.** In the Code tab, use the mode selector in the row under the prompt box. If the prompt box's **+** menu shows a **Permission mode** entry, switch there. When Auto is grayed out or missing, check the model, your Desktop version, and your organization's settings. Cowork has a separate set of permission modes of its own.

**claude.ai/code.** Click **+** in the prompt box and select **Permission mode**. If the option isn't in that menu, use the mode dropdown in the prompt box.

**Claude mobile app.** Tap **+** in the prompt box, then tap the **Permission** row. If the row isn't visible, tap **More** first.